A homework-help site watches only for HTTP error codes. Now and then a student gets no useful answer from Claude Fable 5.2, yet the monitoring dashboard records a success, so the developer has begun scanning replies for apologetic phrases.

The response already carries a dependable signal. Claude Fable 5.2 runs safety classifiers, and a request that it declines still comes back with HTTP 200. What marks the decline is the stop reason:

```json
{"stop_reason": "refusal"}
```

Alongside it, the response includes a `stop_details` object that names the policy area that fired. Because the status code is the same as for an ordinary answer, the site's code has to read `stop_reason` on each response. It can then log `stop_details` to learn which policy area was involved.